**One of our own IAM roles has full S3 permissions yet gets denied on the EFS bucket. Its path is `/anthropic-efs-tools/`. Related?**

Very likely. The rule for an Enterprise Frontier Safeguards (EFS) bucket is that any role of yours needing access must keep `anthropic-efs-` out of both its name and its path. That includes the role that deploys the CloudFormation template.

The bucket policy refuses every IAM role whose name starts with `anthropic-efs-`. Its only exception covers roles in the same AWS account that have no path and whose names begin with `anthropic-efs-<RoleDigest value>-`, where `RoleDigest` is the 20-character value that makes the stack's role names its own. Use a role whose name and path avoid that string.